Two questions settle whether a hand-written Claude API request needs more than `Content-Type`, `x-api-key` and `anthropic-version`. Does the request use a beta feature? If it does, the feature's beta ID goes in `anthropic-beta`. Is the API key scoped to the whole organization? If it is, a workspace ID of the form `wrkspc_...` goes in `anthropic-workspace-id`, unless the call is an Admin API request, which refuses that header. A Messages request that answers yes to both questions sends five headers in all.